During a refactor, Aisha tells Claude, "Have the reviewer use `claude-opus-5-5` just this once." She also wonders whether a one-off choice will survive when she sends the reviewer a second request later.

In Claude Code, Claude starts a subagent (a specialized assistant with its own context) through an Agent tool call, and that call can carry a per-invocation `model` parameter. There the parameter takes a model alias such as `opus`. It doesn't take a full model ID, and it doesn't take `inherit`. Aisha can ask for `opus` on this run, while an exact ID like `claude-opus-5-5` belongs in the `model` field of the subagent's definition.

Her second question has a simple answer. Once Claude has passed an alias, the subagent holds on to it when it resumes or gets a follow-up message.